The rollout memo at a craft-brewery distributor says manual edits to Claude's Slack setup will be locked, "but admins at the top level can still make emergency tweaks." The developer reviewing the memo strikes that line.

Claude Tag read-only mode, the organization setting that limits manual Claude Tag changes, has no carve-out for organization owners. While it is on, claude.ai and Slack refuse the restricted kinds of change from any person, owners included. Those kinds cover turning Claude on or off and changing setting values such as instructions and the model, apart from the exceptions in the Claude Tag read-only mode rules.

The corrected memo routes emergency tweaks through the company's scripts, since Claude Tag API endpoints respond the same with the mode on. Alternatively, an owner can turn the mode off on the **Advanced** tab of Claude Tag's **Slack** page. The API is in beta, for Claude Enterprise organizations only.